A systems administrator at an architecture firm is retiring an old file server. Before switching it off, he wants a list of the named entries on the firewall that stand for addresses and services, so that he can spot the ones tied to that machine.

On his Palo Alto Networks firewall these entries are called objects, and objects are one of the areas named in the listing for PanOS MCP, a Claude marketplace plugin for controlling PA-Series firewalls and Panorama with AI. The listing shows four object tools in two pairs. For addresses there are get_address_objects and get_address_groups. For services there are get_service_objects and get_service_groups. In each pair, one tool is named for individual objects and the other for groups. To trace the old server, he would look to the address pair for its address and to the service pair for its services.